How can a server tell a retried Claude Managed Agents webhook from a new event? The ID does not change between delivery attempts, because it belongs to the event. A Python Flask route can remember the IDs it has handled in its own set and return early on a match:

```python
if event.id in seen_event_ids:  # a retry
    return "", 204
seen_event_ids.add(event.id)
data = event.data
```

The field to deduplicate on is `event.id`, read from the event that `client.beta.webhooks.unwrap()` (beta) returns.